**Newcomer question: is there one list of approved outbound hosts in self-hosted Claude Managed Agents, or do tool servers and sandboxes get handled differently?**

They are handled by separate allowlists, because different parties make the connections.

`mcp.allowed_hostnames` covers the server itself. It names the MCP servers that the server can connect to, and when it's unset the server connects to none.

`egress.allowed_hostnames` covers sandboxes. It names the public hosts that they can reach through the egress gateway, and you can set it only with `egress.gateway_enabled: true`.

Both take exact hostnames and neither has a default. A bare host means different things, though: every port in the MCP list, but only 443 for `https` and 80 for `http` in the egress list.